**Q: Okay, so Claude comes back with a tool name and some arguments. I've got three different Python functions sitting there. How do I get the request to the right one?**

Write a dispatcher, a function that maps tool names to your code. The Claude Cookbook customer service agent recipe (April 3, 2024) calls its version `process_tool_call`. It compares the name with if/elif and pulls the argument out of the input dictionary that arrived in the Claude API response:

```python
def process_tool_call(tool_name, tool_input):
    if tool_name == "get_customer_info":
        return get_customer_info(tool_input["customer_id"])
    elif tool_name == "get_order_details":
        return get_order_details(tool_input["order_id"])
    elif tool_name == "cancel_order":
        return cancel_order(tool_input["order_id"])
```

The keys `customer_id` and `order_id` match the parameter names declared in each tool's `input_schema`.